**Architecture review minutes: letting the research agent start workflow runs**

*Proposal:* enable dynamic workflows on our Claude Managed Agents (beta) research agent, so that it can write a workflow and start a run that checks many sources in parallel.

**Item 1: tool reach.** Priya asked whether agents invented by a workflow could call the team's MCP servers. They can. An agent that the workflow defines gets the session agent's `tools`, `mcp_servers` and skills, currently the complete set. The API doesn't promise the complete set, so we won't treat it as a guarantee. The permission policies on those tools still apply within the run.

**Item 2: model and prompt.** Marcus wanted the citation step to use a separately written agent. A workflow-defined agent can't supply that, since it runs on the session agent's model with a system prompt from the workflow. An agent placed in `workflows.predefined_agents` runs with its own configuration, just as a roster agent does when a coordinator delegates to it. Without any listed agent, all of a run's agents would be workflow-defined. *Decision:* list the citation agent.

**Item 3: thread management.** No client work is needed. The server creates the run's session threads as the workflow requires them.

**Item 4: monitoring.** Lena proposed a webhook to our job tracker. That was rejected because the `workflow_run.*` events have no webhooks. The tracker will read the primary thread's stream, and it can also get the same events by listing the session's events. The client doesn't see the workflow or the agent's calls that start and manage runs, so the tracker will be built from events such as `workflow_run.created`, `workflow_run.phase_started` and `workflow_run.status_ended`.